**Some of our streamed tool calls won't parse, and I can't tell why. What are the possible causes?**

On the Claude API there are two to check. If the tool sets `eager_input_streaming: true` (fine-grained tool streaming), the server forwards input fragments without validating them, and the pieces can add up to invalid JSON. Separately, a response can hit its `max_tokens` limit in the middle of a parameter, which leaves the input cut off.

The stop reason identifies the second case: a value of `max_tokens` means the response ran into the limit. You then choose between retrying the request with a higher `max_tokens` and repairing the partial input yourself. In both cases, guard the parse of the accumulated string.